**A deprecated command kept only as a fallback**

An iOS app that integrates Zoom Virtual Agent through `WKWebView` has one deprecated command that it should support as a fallback and nothing more. URL behavior itself is handled in navigation delegates, with links opening in-app, in `SFSafariViewController`, or in the system browser. The fallback-only command is `openURL`, and the restriction is a hard guardrail in `virtual-agent/ios`, a skill of the partner-built Zoom plugin for Claude in Anthropic's knowledge-work-plugins GitHub repository.